A head of regulatory affairs knows her specialists distrust the AI rollout planned for their team. She wants specific commitments she can make to them.

Anthropic's Enterprise AI Transformation Guide for Life Sciences advises leaders to address scientific skepticism directly, with five actions:

1. Acknowledge past technology disappointments rather than ignoring them.
2. Commit to measuring actual impact on scientific workflows, not just technical metrics.
3. Give scientists clear ways to give feedback and shape the rollout.
4. Commit to sunsetting, meaning retiring, applications that don't deliver.
5. Make clear that AI enhances scientific judgment and does not replace it.

The guide says this honest engagement builds credibility with scientists, bioinformaticians and regulatory specialists, who have seen earlier tools add burden after promising relief. The five actions give her a list of things to say and to do.